**Is there an overlap period for old and new webhook secrets?**

There is none: the previous signing secret is invalid as soon as you replace it. Even a retry of an event first sent earlier carries a signature made with the new secret, so plan to load the new value into your receiver immediately. For organization webhooks, in beta on the Claude API, the Admin API request that triggers the change is `POST /v1/organizations/webhooks/{webhook_endpoint_id}/regenerate_signing_secret`, and its response includes the new `signing_secret`.